A music label's operations bot posts "plugins up to date as of 22:15" by copying a timestamp from the Git-backed collection of Claude plugins. A producer pointed out that the pull at that hour had failed.

The timestamp is `last_sync_ended_at` on the marketplace object of the Plugins API, which Claude Enterprise organizations read at `GET /v1/organizations/plugin_marketplaces/{marketplace_id}` using an Enterprise Admin API key with `read:plugins`. It marks when the most recent synchronization attempt finished, whatever its outcome. A failed attempt sets it just as a successful one does, so the bot has to check that `sync_status` is `success` before it makes its claim.

Two other cases affect the message. For a connected repository that has not synchronized yet, the field holds the time the marketplace was created. For a marketplace that is not synchronized, it is `null`.